**The `agent:` subject in `act.sub`**

An `agent:` subject in `act.sub` marks a Claude Code session that your organization's service identity created rather than a user. The `act.sub` claim names the session's creator in the token issued to sessions in self-hosted environments, a public beta on Team and Enterprise plans. Tokens with this subject omit four claims: `act.email`, `ccr:account_id`, `account_email` and `account_uuid`. Treat a session as user-created only when `act.sub` begins with `user:`.